Your application owns the wait tool: it declares the tool in `tools` on the Claude Messages API and it answers the calls to it. The tool belongs to async tools, where a slow call's outcome is sent in a later message. A supported model such as Claude Fable 5 calls the wait tool when there is nothing more for it to do or say before a result comes. Ending the turn, perhaps to answer the user, is the other option. In both cases the slow call stays running until its outcome is delivered.